Before boarding a long flight, the author of a subtitle translation pipeline on the Claude API wants experiments to continue without her, yet she needs the project folder to be exactly as she left it on landing.

That is how `/claude-api latency-optimize`, the claude-api skill's latency workflow, operates when the user is away. The application's files stay unchanged. Each change is made and timed in a copy of the project, placed in a temporary directory that the session can already write to, and not on a new branch. Every change comes back as a patch file, timing code included, so she can review the patches afterward. Because nothing billed runs without approval, she names a budget before leaving; it covers the runs inside that amount and no more.